When a plant wants one of its systems connected, a usable access path exists more often than not, according to Anthropic's Claude for Manufacturing plugin. Claude is therefore told to check for one before building anything, looking first for a vendor MCP (Model Context Protocol) server, then a community MCP, a documented API, database access, Zapier and finally an export. This ordered check is called working the access ladder. It is Step 3 of the plugin's `custom-connector` skill, and the file `reference/access-ladder.md` describes the ladder in detail.